The Usage and Cost API on Claude Platform is a legacy API made up of two endpoints: `/v1/organizations/usage_report/messages` and `/v1/organizations/cost_report`. Together they give programmatic, granular access to an organization's historical API usage and cost data. The data resembles what the Claude Console displays on its Usage page (`platform.claude.com/spending/api-usage`) and its Cost page (`platform.claude.com/spending/cost`). This request fetches seven days of daily usage with an Admin API key:

```bash
curl "https://api.anthropic.com/v1/organizations/usage_report/messages?\
starting_at=2025-01-08T00:00:00Z&\
ending_at=2025-01-15T00:00:00Z&\
bucket_width=1d" \
  -H "anthropic-version: 2026-10-21" \
  -H "x-api-key: $ANTHROPIC_ADMIN_KEY"
```